`max_tokens`, the Claude API cap on one response, was tested on Anthropic's internal repository-task benchmark with one attempt per task and each model at its default Messages API effort. Going from 16,384 to 64,000 moved Claude Opus 5.5 from 25% of attempts cut off to 0%, and from 57.6% solved to 75.6%, at an unchanged $5.38 USD per solved task. Claude Fable 5.2 went from 85% cut off to 2%, from 20.3% solved to 77.4%, and from $27.96 to $24.42. Costs are at list prices, and the models were measured in separate runs.